Scanning recent logs for anomalies, reviewing changed files for security issues, and translating new strings from a CI job can each be written as a one-line shell command. Output from `git diff` or `tail` is piped to an AI coding tool, or the tool is called by itself in CI:

```bash
git diff main --name-only | claude -p "review these changed files for security issues"
tail -200 app.log | claude -p "Slack me if you see any anomalies"
claude -p "translate new strings into French and raise a PR for review"
```

The tool is the Claude Code CLI, invoked with `claude -p`. It chains with other programs because it is built to be composable, in keeping with the Unix philosophy.